**Q: How can I tell whether prompt caching is doing anything? Timing alone seems like a weak signal.**

Read the `usage` object on the Claude API response. `cache_read_input_tokens` counts tokens read from the cache, and `cache_creation_input_tokens` counts tokens written to it. `input_tokens` and `output_tokens` cover regular input and output. The Claude Cookbook prompt caching tutorial (August 14, 2024, `claude-sonnet-4-5`, Python SDK) accesses the regular fields directly and fetches the two cache fields with `getattr` and a fallback value:

```python
input_tokens = response.usage.input_tokens
output_tokens = response.usage.output_tokens
cache_read = getattr(response.usage, "cache_read_input_tokens", "---")
cache_write = getattr(response.usage, "cache_creation_input_tokens", "---")
```

In its single-turn run, the first cached call showed 187,347 creation tokens and the second showed 187,347 read tokens.